A volunteer organizing a neighborhood marathon has exported the registrations, and the sheet is a mess. Birth dates come in several styles, some cells are empty, and a few runners appear twice. More sign-ups will arrive next week, so she wants a fix that she can repeat.

In the Claude marketplace, the Google Sheets Skills - Automations.app plugin includes `google-sheets-data-cleaning`, a skill for cleaning messy Google Sheets exports. It uses reproducible rules for four things: types, dates, blanks and duplicate rows. Three of those are her exact complaints, namely the mixed birth dates, the empty cells and the repeated runners. Because the rules are reproducible, the same ones can be applied again when next week's export arrives.